**Sequence on screen in "Streaming thinking summaries"**

Anthropic's "Streaming thinking summaries" example for the Claude API puts two pieces of output in front of the user in a set sequence. The summary of Claude's thinking comes first, and it is displayed as it arrives. The answer comes second. An application that follows the example therefore leads with the streamed summary of the thinking and presents Claude's answer after it.